**Troubleshooting: a recent Claude model is missing from your AWS async tools list**

*Symptom.* You planned to use async tools, the Messages API feature that answers a slow custom tool call at once and delivers its outcome later, with Claude Opus 5.6, Claude Fable 5.2, Claude Sonnet 5.6 or Claude Mythos 5.2. Your AWS offering doesn't list the model.

*Cause.* AWS has three offerings, each with its own list: 10 models on Amazon Bedrock, 11 on Claude Platform on AWS and 13 on Amazon Bedrock (bedrock-runtime). Amazon Bedrock lists none of these four models for async tools.

*Resolution by model.*

- **Claude Opus 5.6 or Claude Fable 5.2.** Their availability is identical. On AWS, use Claude Platform on AWS or bedrock-runtime. Outside AWS, they are listed on the Claude API, both Claude Models on Google Cloud offerings (Anthropic managed and Google managed) and Microsoft Foundry (hosted on Anthropic), but not Microsoft Foundry (hosted on Azure).
- **Claude Sonnet 5.6.** The same two AWS offerings list it. Amazon Bedrock is its only gap, since the Claude API, both Google Cloud offerings and both Microsoft Foundry hostings list it too.
- **Claude Mythos 5.2.** Its only AWS route is bedrock-runtime, because Claude Platform on AWS doesn't list it either. The Claude API, both Google Cloud offerings and Microsoft Foundry (hosted on Anthropic) support it, and Microsoft Foundry (hosted on Azure) doesn't list it.

*Before switching to bedrock-runtime.* Async tools there are available through InvokeModel only, so a client built on Converse can't use them. They are also not available in AWS GovCloud.